Documenting hours, understanding pay, and preparing for hard conversations were among the everyday needs of care workers that the National Domestic Workers Alliance was looking to address with new tools. The list also covered contracts, benefits navigation, career growth, and on-the-job decision support. These were features under exploration when Chief Strategy and Impact Officer Alistair Stephenson named them in a Q&A with Anthropic, and the product they were being explored for was Ask Aya, the alliance's AI support tool built on Claude.